Setting `taskOutputMaxChars` or `TASK_MAX_OUTPUT_LENGTH` does nothing in Claude Code as of release 2.1.277. To see what a background task produced, Claude in that release reads the task's output file with Read. Both changes came with the removal of the tool that this approach replaced, the already deprecated TaskOutput tool.